**A `Bash` ask rule and Monitor WebSocket watches**

An ask rule written `Bash` or `Bash(*)` makes Claude Code v2.1.319 or later ask you to approve a WebSocket watch opened by the Monitor tool. An allow rule, a `PreToolUse` hook, `bypassPermissions` mode, and the auto mode classifier can't approve it for you. A `PermissionRequest` hook can. Where nobody can answer, such as in `dontAsk` mode, Claude Code denies the watch.